**No errors anywhere, yet my agent has zero MCP tools. Self-hosted Claude Managed Agents, and the hostname is allowed. Where do I look?**

Check what the hostname resolves to. By default, the self-hosted server connects to a name in `mcp.allowed_hostnames` only at a public address. When a Model Context Protocol (MCP) hostname resolves only to private addresses, saving the agent still succeeds, but the agent's MCP tools are missing.

For a name that resolves into `10.0.0.0/8`, `172.16.0.0/12`, or `192.168.0.0/16` and whose DNS records you control, also list it, without a port, in `mcp.private_hostnames`, then apply the change. Otherwise, allow the server's IP address and use it in the agent's URL. That route requires a certificate that includes the address, and trust in your other allowed MCP servers, which can redirect requests to it.